**When CI runners misbehave, why does the oncall-kit example start by asking whether it's one runner class or all of them?**

The answer narrows down the suspects. According to the fictional runner-infra reference in Anthropic's oncall-kit, trouble confined to one runner class points at that class's image, instance type or pool config. Trouble across all classes points at the scheduler or the cloud provider. The example's sample query for this step is:

```
(query: {{metrics}} → runner.queue_age by class, runner.available by class)
```

Here `{{metrics}}` refers to the metrics capability rather than a named vendor. The kit's generated `STACK.md` file maps each capability to the tool a team's channel actually has connected.